`/code-review --fix`, when run in the background in Claude Code, follows the rewind rule for most subagents: `/rewind` restores only the files Claude had already edited in your conversation. The subagent's edits to any other file stay in place, and you revert them with version control, such as Git. The same rule covers a forked skill (one with `context: fork`) running in the background, which is the default, and every other subagent except a forked skill running in the foreground.